On her first morning with the new app, Hannah, an accounts payable clerk, clicks **Sign in with Microsoft** and sees a short string of characters appear while a browser tab opens. She calls the help desk to ask whether something went wrong.

Nothing did. Her company runs Claude Desktop on 3P with Microsoft Foundry, and she is seeing the device-code flow of in-app Entra ID sign-in. This is the default flow, used when the administrator leaves `inferenceFoundryAuthFlow` unset or sets it to `device-code`.

The app displays a short verification code and opens the Microsoft sign-in page in the default browser. Hannah enters the code on that page and approves access.

For administrators, this flow needs no per-device preparation, but **Allow public client flows** must be enabled on the Entra ID app registration, because Entra ID rejects device-code sign-in without it.